Each common agent task maps to one of eight built-in tool names in Claude Managed Agents (beta). Finding files by pattern is the job of `glob`, and regex text search belongs to `grep`. Replacing a string inside a file uses `edit`. Loading a sandbox file uses `read`, saving one uses `write`, and shell commands go through `bash`. Pulling content from a known URL calls for `web_fetch`, whereas looking up information online calls for `web_search`. Amazon Bedrock does not offer those last two web tools.